OTLP/HTTP is the kind of endpoint that an observability platform must expose before the Claude API can send it OpenTelemetry traces. The endpoint has to accept protobuf encoding and be reachable at an HTTPS URL on port 443. When you enter that URL in the Claude Console as part of a destination (the configuration that tells the API where to send spans and how to authenticate), it needs a hostname, as in `https://gateway.example.com/otlp`, and not an IP address. Your organization also needs credentials for the endpoint, such as an API key.